`freeform/data/README.md` describes the data shapes that mock data must follow in anthropics/agent-sdk-workshop, the hands-on workshop repo for the Python Claude Agent SDK. Anyone adding a breakout, which is an exercise where attendees assemble pre-built tools and sub-agents into an agent, writes its mock data as JSON matching those shapes. This is the second step of adding a breakout: it comes after copying `extend/_template/` to `02-breakouts/your-name/` and before filling in `config.py`.